How much of an HTTP request or response you can read in debug logs from the Anthropic TypeScript SDK (`@anthropic-ai/sdk`) depends on which logger receives them. With some libraries, pino among them, only the message text is printed, so headers and bodies are missing. To see headers and bodies, the default logger (`globalThis.console`) prints them, with two caveats: Node.js and Bun collapse nested values, turning `messages` into `[Array]`, and sensitive data in bodies might be visible.